Requests to `claude-opus-4-8` that set `speed: "fast"` return an error once fast mode for Claude Opus 4.8 ends on November 30, 2026. The combination that triggers the error is this model together with this setting:

```
model: claude-opus-4-8
speed: "fast"
```

Anthropic's changelog entry of October 30, 2026 warns that any app sending such requests will start failing unless it changes.